**Q: Do weekends count toward the deadline on a Safety Case? Our review team works Monday to Friday, and I'd like to automate whatever I can.**

Yes, weekends count. When Anthropic sends your organization a Safety Case, you have 7 calendar days, not business days, and that window has to cover noticing the case, investigating it, and responding.

The Safety Cases API, which is in beta, lets your own tools take on the mechanical parts over HTTP. A job you build can find each new Safety Case, read the case's flagged messages, and send the response that your team decides on. Checking the API regularly for new cases means that fewer of the 7 days pass before a reviewer sees one.